**Q: What kinds of DSR letters does `/legal-response` cover?**

A DSR is a data subject request, such as a request to access, delete or correct personal data. The `/legal-response` skill in Anthropic's Legal Productivity Plugin divides DSR responses into six sub-categories:

1. Acknowledgment of receipt
2. Identity verification request
3. Fulfillment response (access, deletion, correction)
4. Partial denial with explanation
5. Full denial with explanation
6. Extension notification

Both kinds of denial come with an explanation. Templated replies are not meant for every request: the skill tells Claude to stop and recommend escalation when a trigger applies, such as a request involving a minor's data or data subject to a litigation hold. Drafts should be reviewed by qualified legal professionals before being sent.